**Two beta fields that left `BetaMessageParam` in Go v2 (Claude API)**

When `BetaMessageParam` became a union with one type per role in v2 of the Claude API Go SDK (API version `2026-10-21`), its `ClearAt` and `OutputConfig` fields went to the system role's type. Go code that assigned them on the old struct now assigns them on a `BetaSystemMessageParam`. References to the type and constants need an update too: any identifier that began with `BetaMessageParamClearAt` in v1 begins with `BetaSystemMessageParamClearAt` in v2.